Midway through a documentation sprint, Chloe wants to give one particular agent a correction herself, without asking the lead agent to relay it. In a Claude Code agent team she can do that from the lead session by typing `@name` followed by the message, with the teammate's name in place of `name`:

```text
@editor Use British spelling in the install guide.
```

Claude Code delivers the text by writing to that teammate's mailbox file. If the write fails, a notification appears in this form:

```text
Couldn't write to @name's inbox — message not sent. Try again.
```

The teammate has received nothing at that point, but Chloe doesn't have to retype her correction. Claude Code keeps the text in the prompt box so that she can send it again.